`forward_metadata`, whose full key is `inference.credentials.assertion.forward_metadata` (`CMA_INFERENCE__CREDENTIALS__ASSERTION__FORWARD_METADATA`), names session metadata keys on a self-hosted Claude Managed Agents server using the `oauth_exchange` supplier. The server sends those keys' values to the assertion callback, the HTTP service that returns a signed assertion, inside the request body as `session.metadata`. The setting has no default. Because the API caller wrote those values, the callback should verify them against your own records.